GovTribe is a plugin listed in the Claude marketplace on claude.com. Its listing describes it as "Government contracting research, capture, pricing, and proposal workflows using the GovTribe MCP server." MCP stands for Model Context Protocol. The four areas of work that the description names are researching government contracting, capturing opportunities, pricing and preparing proposals, and the listing page offers an "Add to Claude" button.